After a verification run, a QA analyst at a retailer wanted to open the old and new results for a given test input and compare them by eye. She needed to know where they were kept.

During its fresh-input check, the Code Modernization plugin's `/code-modernization:modernize-verify` command writes only under `analysis/$system/equivalence/fresh/`, plus `fresh-cases.json` and `FRESH_EQUIVALENCE.json` beside it. The real outputs (records, reports, responses, not just a status line) go in `fresh/legacy/<id>/` and `fresh/new/<id>/`. They are listed in `analysis/$system/equivalence/fresh-cases.json`, with paths relative to that file's folder:

```json
{"cases": [{"id": "F01-out", "input": "F01", "title": "…", "legacy": "fresh/legacy/F01/out.txt", "new": "fresh/new/F01/out.txt", "mask": [...]}]}
```

The `input` field groups the outputs of one run, and only the proof pack reads it. The schema is at the top of `compare.py`.